A team coach reviewing a stack of practice papers notices many answers that are logically sound but miss what the problem was asking. He wonders how large that gap can get and what causes it.

One set of figures appears in `verifier_patterns.md`, a reference file of the math-olympiad plugin in anthropics/claude-plugins-official. Under Pattern 60, "Easiest-interpretation trap", the file cites 63 "technically correct" solutions, of which only 13 were "meaningfully correct." It attributes the gap to solving the easiest grammatically valid reading of a problem instead of the intended one, and adds that olympiad problems often plant an easy misreading.

The pattern's remedy is something the coach can teach directly: before solving, write down 2–3 readings of the statement and flag whichever one makes the problem trivial.